**Who looks after the tokens and keys for a Claude Enterprise MCP tunnel, and who rotates them?**

Your organization does both. You secure three kinds of secret with your own secrets-management controls: the connect token, which authenticates the tunnel client's outbound connection; the setup token; and the TLS private keys, meaning those of your certificate authority (CA) and your server certificate. You also replace three things in time: the connect token, the server certificate, and the CA, so track their expiry dates. Certain combinations of these secrets are dangerous. A connect token together with either a setup token or one of the private keys lets an attacker impersonate your proxy and read your requests.